The default workspace needs care when a Legacy ZDR (legacy zero data retention) organization on Claude Platform sets up customer-managed encryption keys (CMEK). If you attach a key to the default workspace, you can't turn off retention there afterward. This holds even for requests from people who didn't choose a workspace, so their traffic falls under the same retention.